A Pro, Max, or Ultra user who opens saved memory in Settings may find two duplicate notes merged, related notes linked, or an outdated line sitting under a History heading within its original note. Claude made those changes by reorganizing what was there, without adding any new facts. Choosing either Pause memory or Reset memory brings the activity to a stop. The source of these edits is the review of memory that Claude performs in the background from time to time.